A data analyst was handed three AWS values by her platform team: an access key ID, a secret access key and a session token. She wants to look at how an agent's stored notes evolved. She found a place in her curl command for the first two values, but the third has nowhere obvious to go.

In the example request for List Memory Versions on Amazon Bedrock, the beta Claude API endpoint that returns a memory store's change history, the session token travels as an HTTP header named `x-amz-security-token`. It accompanies the Signature Version 4 (SigV4) signing, which uses the other two values:

```bash
--aws-sigv4 "aws:amz:$AWS_REGION:bedrock" \
--user "$AWS_ACCESS_KEY_ID:$AWS_SECRET_ACCESS_KEY" \
-H "x-amz-security-token: $AWS_SESSION_TOKEN"
```

So `$AWS_SESSION_TOKEN` stays out of `--user`, which holds only the key ID and secret. The header uses double quotes so that the shell expands the variable.